Every time a new squad forms at a furniture marketplace, one administrator works through a checklist: make a separate space for its Claude work, add the people, and set up an identity for its build pipeline. The Anthropic Terraform provider, currently in beta with breaking changes expected, can hold that setup as organization resources. Its types include:

- Workspaces and people: `anthropic_workspace`, `anthropic_workspace_member`
- Service accounts: `anthropic_service_account`, `anthropic_workspace_service_account`
- Workload Identity Federation: `anthropic_federation_issuer`, `anthropic_federation_rule`, `anthropic_federation_rule_workspace`
- External keys: `anthropic_external_key`

All of these need an organization-level credential, such as a login or federation profile with the `org:admin` scope. An Admin API key is narrower: among these types it covers only workspaces, workspace members and external keys. The pipeline identity on the checklist therefore calls for `org:admin`. The Terraform Registry lists the remaining types and the data sources.